The Kpler MCP connector, the Claude marketplace plugin that gives Claude read-only access to Kpler's maritime and commodities intelligence, includes six arbitrage tools. They are `kpler_get_arbitrage_benchmarks`, `kpler_get_arbitrage_combinations`, `kpler_get_arbitrage_products`, `kpler_get_arbitrage_regions`, `kpler_get_arbitrage_timeseries`, and `kpler_get_arbitrage_timeseries_rolling`. None of the six can modify data in Kpler's systems.